Two parties call an OAuth authorization server in a Claude Platform MCP tunnel setup (research preview): the user's browser requests `/authorize`, and Anthropic's back end requests `/token`, `/register` and the discovery documents. The flow fails if the back end is blocked by IP address. You can avoid allowlisting Anthropic's egress ranges by sending the backend calls through the tunnel while `/authorize` remains on your current public hostname. This split is the workaround for a source-IP allowlist.